Before an HTML eval report is generated for a Claude application, every input case needs a result from the model that matters to the user. Two routes satisfy this. If the earlier pilot run happened to include all cases, its results are kept and nothing is rerun. If it left any out, the entire set is run first. The `/claude-api build-eval` workflow calls this complete pass the baseline run and builds its report on top of it.